**Q: How do I stop Claude Code dynamic workflows from burning through my token budget?**

Start with the prompt. A dynamic workflow is a script Claude writes to coordinate many subagents, and the structure you describe is the structure you get. Say how much verification should run and which stages could use a cheaper model, such as mechanical extraction.

Next, watch the cost of each run. Verifying everything costs more than verifying nothing, and you set that dial in the prompt. One example run, fact-checking 10 claims against four source files, took 1.3 minutes and cost $0.60.

Scale matters too. The same structure handles hundreds of items, within the runtime's cap of 1,000 agents per run, but your token budget is the constraint to plan around.